**Q: How do I build a multi-block system message in the Claude Java SDK v3, both normal and beta?**

Call `addSystemMessageOfBlocks`. It replaces v2's `addSystemMessageOfBlockParams` and also the v2 beta method `addSystemMessageOfBetaContentBlockParams`.

Outside beta, the list holds `TextBlockParam` objects with no `ContentBlockParam` wrapper around them:

```java
// v2
builder.addSystemMessageOfBlockParams(List.of(ContentBlockParam.ofText(textBlock)));

// v3
builder.addSystemMessageOfBlocks(List.of(textBlock));
```

In beta, each block is a `BetaSystemMessageParam.Content.SystemMessageContentBlock`, which you create with `ofText`, `ofToolAddition`, or `ofToolRemoval`.

The reason is that v3, the version for API version `2026-10-21`, gives system-role messages a content class of their own, `SystemMessageParam.Content`. That is also the class `addSystemMessage` now takes. Passing `addSystemMessage` a plain `String` still works as it did.